**I've shared a bunch of Claude chats over the past few months and honestly lost track. Do I have to open every conversation to check which ones other people can see?**

There's a single list for this. In Claude, go to Settings > Privacy and look under Shared chats. Each chat you've shared appears there with the date and who has access to it.

You can also act from that list, since it lets you turn off sharing chat by chat. To remove just one person while keeping others, open the chat itself, click "Share" and remove them under People with access.